**Do and don't: preparing a deliverable-focused outcome in Claude Managed Agents**

An outcome (beta) tells a Managed Agents session what the finished artifact should be. A grader then scores the artifact against a markdown rubric that you supply.

**Do start from an example when you have no rubric.** Hand Claude an artifact you already know is good, ask it to analyze why that content is good, and convert the analysis into criteria. Results from this middle-ground method are often better than those from criteria written with no example at hand.

**Don't leave the deliverable's structure unsaid if it matters.** A rubric can prescribe it. A rubric for a discounted cash flow (DCF) model does so under one heading:

```markdown
## Output Quality
- All figures are in a single .xlsx file with clearly labeled sheets
- Key assumptions are on a separate "Assumptions" sheet
- Sensitivity analysis on WACC and terminal growth rate is included
```

These lines settle the file count and format, where the key assumptions go, and which sensitivity analysis must appear.

**Do remember where the evaluation happens.** The grader is given a separate context window and does not share the main agent's. The design keeps the agent's implementation choices from swaying the judgment of the artifact.

**Don't assume the session's record goes away when the outcome ends.** Sessions are stateful, and a transcript persists until you delete it.

**Don't count on zero data retention (ZDR).** Managed Agents is ineligible for it, apart from self-hosted Managed Agents under Legacy ZDR.